**Runner egress rule**

The runner egress rule is the outbound network rule that you apply to self-hosted Claude Code runners behind the self-hosted Agent Proxy (public beta). It allows egress for the runner's user only to the proxy's address on the proxy's port, and it allows no DNS. Calls to the Anthropic API therefore go through the proxy too. Give the runner a hosts entry for the proxy's host.